Coaches using a debate-practice tool ask Claude for a long rebuttal, then watch a spinner until the entire speech lands at once. They would rather see output begin while the rest is still on its way.

Streaming in the Anthropic C# SDK fits this. A streaming call delivers the response as a series of chunks, and the program can process each chunk as soon as it arrives, without waiting for the full response. The method is `client.Messages.CreateStreaming`, consumed with `await foreach`:

```csharp
AnthropicClient client = new();

MessageCreateParams parameters = new()
{
    MaxTokens = 1024,
    Messages = [new UserMessageParam { Content = "Argue against school uniforms." }],
    Model = Model.ClaudeOpus5_6,
};

await foreach (var message in client.Messages.CreateStreaming(parameters))
{
    Console.WriteLine(message);
}
```

The file needs `using System;`, `using Anthropic;` and `using Anthropic.Models.Messages;`. The loop body runs once per chunk, so that is where the tool updates the coach's screen.